**Supplier websites in the morning, label software in the afternoon**

A small brewery wants an agent for two chores. One is reading hop prices from suppliers' websites and filling in their order forms. The other is updating batch numbers in an installed label-printing program that has only windows and menus.

Claude Platform has a separate tool for each. The browser use tool lets Claude navigate, read and interact with webpages in your own browser environment, which matches the supplier chore: everything happens on webpages. The computer use tool gives Claude screenshot, mouse and keyboard control of a desktop environment, which matches the label program: Claude views the screen through screenshots and operates it by clicking and typing.

The deciding question is what Claude has to operate. Webpages point to the browser use tool, and a desktop program points to the computer use tool.